**Before and after: review notes on a large input set for a Claude app eval**

A developer collected 400 inputs for an eval (cases that a Claude-powered app is run on and graded against) and needed the app owner's approval. Her first note was rewritten. The numbers are illustrative.

**Before**

> Gathered a big set of questions. Coverage looks reasonable and the mix seems about right. Summary attached. OK to proceed?

**After**

> The set has 400 inputs: 220 `how-to`, 120 `billing` and 60 `bug-report`. That is too many to read in full, so I drew a stratified sample of 40, spread across the three tags as 22, 12 and 6. The full text of each sampled case is in the review file. Programmatic checks cover the other 360.
>
> While reading, please judge whether these inputs match what the app really receives, whether an obvious kind of case is absent, and whether any of them test something that doesn't matter.

**What changed**

*Verdicts became numbers.* "Looks reasonable" and "about right" give the owner nothing to verify. Observations about an input set should be counts, named cases or measured scores.

*The summary became cases.* An owner approves inputs by looking at the inputs themselves. Normally that means all of them.

*The size was handled openly.* Well past a hundred cases, a person will not review each one, so the work is divided. The owner reads a stratified sample, meaning a subset that draws from each kind of case, and code checks the remainder.

*The open-ended request became three questions.* They cover representativeness, missing cases and irrelevant cases.